**Q: Zoom Phone API: how do I fetch, mark read, or delete one voicemail?**

All three actions share one path, `/phone/voice_mails/{voicemailId}`, and differ by HTTP method:

```
GET    /phone/voice_mails/{voicemailId}
PATCH  /phone/voice_mails/{voicemailId}
DELETE /phone/voice_mails/{voicemailId}
```

GET returns the voicemail's details under the operation ID `getVoicemailDetails`. PATCH updates the voicemail's read status and is named `updateVoicemailReadStatus`. DELETE deletes the voicemail and is named `deleteVoicemail`. These entries come from the Zoom Phone endpoint inventory in the Zoom plugin's rest-api skill (anthropics/knowledge-work-plugins), which gives the base URL as `https://api.zoom.us/v2`. That inventory notes that scopes are defined per operation, so check Zoom's API Hub page for each one before implementing.